The Allo plugin for Claude, a connector for SMS, calls and CRM data, includes tools for two kinds of notes. Its marketplace listing names two for contact notes and three for conversation notes:

```
allo_create_contact_note
allo_delete_contact_note
allo_create_conversation_note
allo_get_conversation_note
allo_delete_conversation_note
```

Going by the names, both kinds have a create tool and a delete tool, and conversation notes also have a get tool.